Four shops were invited to price a job, the deadline came and went, and one of them has sent nothing. The commodity buyer preparing the review wonders whether to write them off as uninterested or remove them from the table.

The supplier-bid contract in Anthropic's claude-for-manufacturing plugin rules out both. In the bid comparison at step 12 of the `supplier-quote-request` skill, a supplier with no bid keeps its row. The row reads "no response" and shows the due date and the number of days past it. It is never marked "declined" and never dropped, in keeping with the contract's practice of recording only what a supplier actually stated.

If the buyer decides while the shop is still silent, the selection record, which captures the decision, names that supplier in its `not_responded` list.